A developer writing a smart TV app needs a short code to show on screen so that a viewer can link a Zoom account. In Zoom's device flow for devices without browsers, as the zoom-oauth skill in the partner-built Zoom plugin (anthropics/knowledge-work-plugins) describes it, the first request supplies that code:

```bash
POST https://zoom.us/oauth/devicecode?client_id={CLIENT_ID}

Headers:
Authorization: Basic {Base64(ClientID:ClientSecret)}
```

Zoom answers with six fields:

```json
{
  "device_code": "DEVICE_CODE",
  "user_code": "abcd1234",
  "verification_uri": "https://zoom.us/oauth_device",
  "verification_uri_complete": "https://zoom.us/oauth/device/complete/{CODE}",
  "expires_in": 900,
  "interval": 5
}
```

The `user_code` is what the viewer sees, while `device_code` is what the app sends when polling for a token. The device code lasts 900 seconds, or 15 minutes, and `interval` tells the app to poll every 5 seconds.